An admin who wants one employee's Claude Office add-in to use its own gateway token, or a different cloud region from everyone else's, can store that setting on the person's Azure AD account as an extension attribute. The tool for this job comes from Anthropic's anthropics/financial-services repository on GitHub. After installing the `claude-for-msft-365-install` plugin, the admin runs the `/claude-for-msft-365-install:update-user-attrs` command in a session.